**What happens to running background commands when a non-interactive Claude Code run ends**

A non-interactive Claude Code run may deliver its result while shell commands are still going in the background. If the main conversation launched such a command, Claude Code can keep waiting for it after the result. Commands launched by a background subagent, meaning an agent with its own context window working on a task in the background, are stopped once the run exits. This is the behavior of runs started with the `-p` flag.